**IDs are correct, so why "not found"?**

*I've triple-checked the session ID and thread ID, and my hand-rolled HTTP call to a Claude Managed Agents thread stream still returns 404. I thought a header problem would show up as some other error.*

A missing header can produce exactly this 404. The session thread endpoints are beta-gated, so for a request that carries no managed-agents beta header at all, they don't exist. The required beta header is `managed-agents-2026-04-01`. The other causes of a 404 on a stream URL are a wrong ID, which you've ruled out, and a wrong path. Compare yours against the two valid forms:

```
GET /v1/sessions/{session_id}/events/stream
GET /v1/sessions/{session_id}/threads/{thread_id}/stream
```

There is no `/threads/{thread_id}/events/stream` endpoint, because `/events/stream` exists only at the session level.